Nadia administers a shared Linux server. A developer reports that the jobs he hands to Claude through Claude Desktop die each time he closes his laptop, though the server hasn't restarted.

He is using an SSH session, which runs Claude Code on the remote machine and can normally keep a task going after the laptop closes or Desktop quits. The task stops if the machine ends a user's processes when the SSH connection closes. On Linux, the setting to examine is systemd-logind's `KillUserProcesses`. The developer asks Nadia two things: whether it is set to `yes`, and whether it applies to his user. When both are true, his task ends along with the connection, and the remedy is for Nadia, as the machine's administrator, to exempt his user.